**Plugin source types versus marketplace source types**

In Claude Code, a plugin source says where one plugin is fetched from, and a marketplace source says where the `marketplace.json` file itself is fetched from. The names `url`, `github`, and `npm` exist in both groups. `git` exists only as a marketplace source, while `git-subdir`, `archive`, and `command` exist only as plugin sources. `url` changes meaning between the groups: as a plugin source it is any git repository, and as a marketplace source it is a direct link to a `marketplace.json` file.